**Q: I've joined a session with the Zoom Video SDK for Web, and now I'd love to actually see someone on my page. How do I get a participant's video into my HTML, and how do I remove it afterward?**

Use `attachVideo()` and `detachVideo()` on the media stream. `attachVideo()` takes the user's ID and a quality value such as `VideoQuality.Video_360P`, attaches that user's video and returns an element. You add the element to your page yourself. `detachVideo()` takes only the user's ID and detaches the video.

```javascript
const element = await stream.attachVideo(userId, VideoQuality.Video_360P);
container.appendChild(element);

// Later
await stream.detachVideo(userId);
```

`VideoQuality` is imported from `@zoom/videosdk`, and `stream` comes from `client.getMediaStream()`, which must only be called after `client.join()` completes.